**My remote MCP server rejects Claude Code's connection and I can't see why. Separately, one of our managed plugin marketplaces never seems to update. Where do I look?**

Claude Code 2.1.329 (November 19, 2026) added a diagnostic row for each problem.

For the server, run `/mcp` and open that server's page. A "Server message" row shows the JSON-RPC error message sent by a remote HTTP MCP (Model Context Protocol) server that refuses the connection.

For the marketplace, run `/status` and find the "Marketplace auto-update" row. It names the managed marketplaces that get no automatic updates and gives the reason.